**Q: The connection check passed when I connected our gateway in Claude Tag, so the setup must be right. Why does Claude get 403 from the gateway when it works in our Slack channel?**

A passed check doesn't prove that real agents are accepted. The federated agent access connection check uses the **Control subject**, which is a reserved agent. If your gateway rule accepts only specific agents and lists that subject, the check passes while a channel whose agent isn't listed gets 403. Add the channel's full subject after confirming that it starts with your **Subject prefix**, `wimse://identity.anthropic.com/org/<your organization ID>/agent/`. A gateway that pins exact subjects should also list the **Control subject**, with no access.